**Q: Removed the wrong person from our Claude org by mistake. If I add them back, do they start from zero?**

No. A member who is removed from a Claude Team or Enterprise organization and later added back has their previous chats, projects, and skills restored. Two conditions apply: they must rejoin the same organization, and they must use the same email address they had before.

This works because removal doesn't delete a user's account or data. Projects in the new version of projects (beta) also come back when the account is re-added, and unshared skills reappear under Customize > Skills. Permanent deletion requested through Anthropic Support is a different action, and it can't be undone.